**Q: I've already saved `reviewer` and `test_writer` as Claude Managed Agents. How do I wire a boss agent over them in Python?**

Create a third agent, the coordinator, and roster the two in its `multiagent` field. The SDK sets the `managed-agents-2026-04-01` beta header for you.

```python
orchestrator = client.beta.agents.create(
    name="Engineering lead",
    model="claude-opus-5-6",
    system="You coordinate engineering work. Delegate code review to the reviewer and test writing to the test agent. For a change across many files, start a workflow run that reviews them in parallel.",
    tools=[{"type": "agent_toolset_20260401",
            "default_config": {"permission_policy": {"type": "auto"}},
            "configs": [{"name": n, "enabled": False} for n in ("web_fetch", "web_search")]}],
    multiagent={
        "type": "multiagent_20261001",
        "subagents": {
            "type": "enabled",
            "predefined_agents": [
                reviewer.id,
                {"type": "agent", "id": test_writer.id, "version": 4},
                {"type": "self"},
            ],
            "inline_agents": {"type": "disabled"},
        },
        "workflows": {"type": "enabled", "predefined_agents": [reviewer.id],
                      "inline_agents": {"type": "disabled"}},
    },
)
```

The roster holds the latest reviewer, version 4 of the test writer, and copies of the coordinator. Disabling `inline_agents` keeps delegation to listed agents. The `system` prompt covers whom to delegate to and when to start a workflow run.